**Q: I assumed the language server hookup in Claude Code only reports errors after edits. Can Claude also use it for things like "go to definition"?**

Yes. Error reporting is the automatic part, but Claude can also call Claude Code's LSP tool directly to navigate code. Through it, Claude can:

* Jump to a symbol's definition
* Find all references to a symbol
* Get type information at a position
* List the symbols in a file
* Search for a symbol by name across the workspace
* Find implementations of an interface
* Trace call hierarchies

All of this depends on a running language server. Install a code intelligence plugin for your language along with the server binary. The tool stays inactive in cloud sessions.